**An MDM profile with only app-behavior keys**

App-behavior keys are a category of configuration keys for Claude Desktop on third-party (3P). When a device's MDM (mobile device management) profile contains only app-behavior keys, the app applies the configuration from the Enterprise Admin Console, the editor that administrators use in a browser on claude.ai. The exception is the set of keys that Claude Desktop takes from the profile alone, which the console's configuration doesn't decide.